`supportsFastMode` lets users of Claude Desktop on third-party (3P) 20.10192.0 or later turn on fast mode, the quicker and costlier response option, in Code sessions. Two list details can cancel it. When `inferenceModels` holds several entries for the same Claude model, every one of them needs the mark, and leaving one unmarked blocks fast mode for all of them. Separately, an entry whose model ID finishes with a hyphen and a date, in the form `-YYYYMMDD`, never allows users to enable fast mode.